**View modes in the Code tab**

View modes control how much detail appears in the chat transcript of Claude Desktop's Code tab. To switch, open the **⋯** menu after the session title, select **Transcript view**, and pick a mode. If that menu shows **View options** instead, select it and choose a mode under **Transcript view**. Pressing Ctrl+O cycles through the modes, and the shortcut is the same on macOS and Windows.